**Q: Our team lead agent on Claude Managed Agents needs to route reviews to one specialist and tests to another. Is naming them in the prompt enough?**

You need two pieces. First, list the specialists in `subagents.predefined_agents`, inside the `multiagent` block of the lead agent's definition. These are agents you have already created, and each keeps its own configuration. Second, say in the lead's system prompt which work goes to whom. An agent named "Engineering Lead" can use this prompt:

```text
You coordinate engineering work. Delegate code review to the reviewer agent and test writing to the test agent.
```

The list makes those agents available, and the lead determines when to call them. Managed Agents is in beta (header `managed-agents-2026-04-01`). This setup uses the `multiagent_20261001` type, which Amazon Bedrock doesn't offer.